**Q: How do I pick a workspace when the `ant` CLI authenticates through Workload Identity Federation?**

Use a federation profile, a named configuration file that both `ant` and the Anthropic SDK read. Exporting `ANTHROPIC_WORKSPACE_ID` alone won't do it, because without a profile `ant` leaves that variable out of the token exchange.

Put `workspace_id` in `<config_dir>/configs/production.json`:

```json
{
  "version": "1.0",
  "authentication": {
    "type": "oidc_federation",
    "federation_rule_id": "fdrl_...",
    "identity_token": {
      "source": "file",
      "path": "/var/run/secrets/anthropic.com/token"
    }
  },
  "organization_id": "<your organization UUID>",
  "workspace_id": "wrkspc_..."
}
```

Then name the profile:

```bash
export ANTHROPIC_PROFILE=production
```

The minted Claude Platform token is scoped to the workspace in the profile.